**Q: While old and new installs overlap in a Claude Enterprise MCP tunnel certificate option change, which one serves traffic?**

Either one. For as long as both installs are connected to the tunnel, any request can land on the first install (old certificate option) or on the second install (new certificate option). Don't assume that the first install keeps all the traffic until you remove it.

The overlap also affects capacity: both installs count toward the tunnel limits. All installs together should total at most three tunnel clients, meaning pods and hosts, or one can be refused. Plan the second install's size with the first install's clients included in the sum.